`amount` and `period_to_date_spend` in a List Effective Spend Limits row (Claude API, `GET /v1/organizations/spend_limits/effective`, Claude Enterprise organizations only, not Claude Console) are strings, not numbers, expressed in the minor unit of `currency`, which is cents for USD. These fields come from the example row:

```json
{
  "amount": "50000",
  "currency": "USD",
  "period": "daily",
  "period_to_date_spend": "12050.5"
}
```

The spend value includes a fractional cent because metered usage is not rounded to whole cents. `amount` is `null` when no limit applies for that period.